**Stripping thinking in the middle of a tool call**

*My agent loop removes thinking before every Claude API request. Is there any moment when I should hold off?*

Yes: while a tool call is still open. Leaving `thinking` blocks out of the history is allowed in general, from the start, from the end, or entirely. However, an assistant turn whose `tool_use` block still awaits its `tool_result` should keep its thinking. Here `tool_use` is the block that requests a tool call, and `tool_result` is the block that answers it. Have your stripping logic look for an assistant turn with a pending tool call and skip that turn, so its thinking stays in place.